**The `O(subagents × servers)` re-fetch cost in MCP**

Fetching `tools/list` anew per session and per server adds up to an `O(subagents × servers)` cost for MCP clients. Turning sessions into an opt-in would leave that cost in place, because a client can reuse a cached list across session boundaries only if it knows the server never mutates lists per session, and that cannot be known beforehand. The mere possibility of sessions forces the re-fetch. This is one argument SEP-2567 (created 2026-03-11) makes for removing Model Context Protocol sessions altogether.